# Domains and domain proof for Linked billing apps

Before Anthropic reviews a Linked billing app (a beta feature of Claude Platform OAuth that lets a developer bill requests to customers who link their organizations), the Claude Console can ask the developer to prove control of a domain with a DNS TXT record. These rules apply to organizations without invoiced billing. An organization that Anthropic invoices for API usage proves no domain.

## What counts as a domain

A domain here means a hostname with any leading `www.` removed. A homepage at `https://www.example.com` therefore has the domain `example.com`, and the homepage's domain is the app's domain. Proof extends downward: a proven domain covers itself and its subdomains. It also lasts, because a proven domain stays proven.

## Coverage doesn't extend sideways

Two subdomains of the same parent don't cover each other. With the homepage on `app.example.com`, a redirect URI on `auth.example.com` falls outside the homepage's domain. Placing the homepage on `example.com` brings both hostnames under one domain.

## Local addresses

Redirect URIs on `localhost`, `127.0.0.1`, or `[::1]` are local, and they needn't be on the homepage's domain. The Console leaves them out of its domain checks. Editing one on a live app still sends the app to review.

## Reusing earlier proofs

Proven domains belong to the organization. When they already cover the homepage and every redirect URI that isn't local, publishing skips the **Prove your domain** step. In that case the redirect URIs are also free to sit on domains other than the homepage's.